**Listing the edits that would cause 400 errors**

On Claude Fable 5.2, resending thinking blocks after changing the system prompt, tools, or earlier messages fails the prefix check and returns a 400 error by default. If your own code constructs `messages`, a test session can expose these edits. Send the `thinking-binding-controls-2026-08-01` beta header with `prefix_mismatch_behavior: "drop_block"`, so that affected blocks are dropped and the session continues. Record `input_transformations` as it runs, and treat every `prefix_binding_mismatch` entry as something to fix.